**An agent step that must begin with a particular tool**

Picture a Claude API workflow where one step should always run a search tool. On a model without forced tool use, naming that tool through `tool_choice: {"type": "tool", "name": "..."}` returns a 400 `invalid_request_error`. The instruction moves into the conversation: a `user` message asks Claude for the tool. Afterward, the code inspects the response to verify that the call happened rather than assuming so. The `tool_choice` value that goes with this approach is `auto`.